# Memo to a colleague starting "AI Fluency for Scientists (beta)"

You asked what you would take away from this Claude Academy course. Here are its advice on where to begin, the skills it teaches and the things you build.

**Decide before you share.** The course advises making a plan for how you will collaborate with an AI before you give it your work. Part of that plan is a set of rules about which data you feel comfortable sharing.

**Three skills.** One follows directly from those rules: you learn to get help analyzing sensitive data while not sharing the data. Another concerns verification, since you practice requesting answers that display their code, assumptions and sources so that you can check them. The third is delegation, in which you hand off an entire workflow and then test whether the result deserves your trust.

**Three things you build.**

- A workspace in which Claude already knows your research, which ends the need to explain it again.
- An agent that finds the new papers in your field and reports to you every week.
- A benchmark of five tasks that shows whether a new model is better at your work.

**Why the benchmark is personal.** New models are released often, and the public scores attached to them say little about what you do. A benchmark made for the tasks you care about gives you a repeatable measurement, and when a model comes out you can learn within minutes whether it handles your work better.